The root-level dependency files in an `anthropic` Python SDK upgrade are the manifests, which declare requirements, and the lockfiles. For a Claude API project moving from 0.x to 1.x they are:

- `pyproject.toml`
- `requirements*.txt`
- `setup.py` / `setup.cfg`
- `Pipfile`
- `uv.lock`
- `poetry.lock`

They count as in scope whenever any code beneath them is being upgraded, and this should be stated when the scope is confirmed.